# Worked Example: Splitting Sales Work Between a Lindy Agent and a Team

Lindy is an AI-powered automation platform, built on the Claude Platform as a customer, that lets businesses create agents to automate repetitive tasks alongside human teams. This example follows one SaaS startup described in Anthropic's case study of Lindy, where Claude Sonnet 3.5 is named as the default model.

**Step 1: Place the work in a category.** Claude powers Lindy agents in three main categories. Go-to-market agents handle initial outreach and qualification, customer support agents resolve routine queries, and executive assistant agents handle scheduling and information synthesis. Finding and contacting prospects falls under go-to-market workflows.

**Step 2: Identify the agent's share.** The startup used a Claude-powered Lindy agent for two jobs, which were identifying leads and personalizing initial outreach.

**Step 3: Identify the people's share.** With the early stage covered, the startup's sales team was free to concentrate on high-value conversations and strategic account development.

**Step 4: Read the outcome.** The agent booked 40+ meetings monthly for the startup.

**Step 5: Set it beside the broader figures.** The case study reports two wider results for Claude-powered Lindy agents. Time-to-qualified-lead fell by 72% for sales teams, and customers' go-to-market and support workflows saw 3-5x productivity gains. These two figures are stated for sales teams and customers generally and are not attributed to this startup, so they should be kept apart from its monthly meeting count.